An application that switches among executor models while keeping one advisor tool definition needs an advisor that pairs with all of them. In the Claude API's beta advisor tool, where an executor consults an advisor model mid-generation, just two models are valid for each executor in the compatibility list: `claude-fable-5-2` (Claude Fable 5.2) and `claude-mythos-5-2` (Claude Mythos 5.2).

```python
# Python
tools = [
    {
        "type": "advisor_20260301",
        "name": "advisor",
        "model": "claude-fable-5-2",
    }
]
```